**Glossary of risk detection pricing terms**

These entries define the terms used when discussing the cost of risk detection in self-hosted Claude Managed Agents. Risk detection runs checks, and each check reviews agent sessions.

**Review.** One unit of risk detection work. Each review is a call to Claude Haiku 5.5, made through the server's inference provider.

**Claude Haiku 5.5.** The model that performs every review. Its rates on the Claude API are found under Model pricing.

**First check.** The initial run of risk detection. It reviews sessions from a window of the last 28 days.

**Daily check.** Each run after the first. Instead of repeating the 28-day sweep, it reviews the sessions that are new or changed since the last check. Together, the first check and the daily checks form the two stages in which sessions are covered.

**Agent selection.** The set of agents that an administrator chooses for review. It is one of the two things that limit spend, and choosing fewer agents is how an administrator reduces cost.

**Daily limit.** The second thing that limits spend. When the day's risk detection spend reaches $2,000 USD, checks stop.

**List prices.** The price basis for the daily limit. The $2,000 USD figure is counted at list prices.